**I always forget whether Sunday is 0 or 7 in cron. I think either works for an `anthropic_beta_deployment` schedule, but can you confirm, and remind me of the field order?**

Either works. In the Anthropic Terraform provider, `schedule.cron.expression` on the `anthropic_beta_deployment` resource is a 5-field POSIX cron expression. The fields, in order, are minute, hour, day-of-month, month and day-of-week. Day-of-week runs from 0 to 7, and both 0 and 7 mean Sunday.

As an example, "0 9 * * 1-5" means weekdays at 9am: minute 0, hour 9, any day of the month, any month, and days 1 through 5 of the week.